A Rails app for planning band tours looks up the weather in one city, shows that step, and then adds the next stop on the route. The developer needs to advance the exchange one turn at a time.

In the Ruby SDK's tool runner, a beta helper that runs Claude's tool calls, `next_message` gives that step-by-step control. When it returns, the assistant message and tool result for the turn are already appended. `feed_messages` injects follow-up messages between turns and takes a splat, not an array. `runner.params.update(...)` changes request parameters in place. `GetWeather` is a tool class defined elsewhere.

```ruby
runner = client.beta.messages.tool_runner(
  model: Anthropic::Model::CLAUDE_OPUS_5_6,
  max_tokens: 1024,
  max_iterations: 10,
  tools: [GetWeather.new],
  messages: [{role: "user", content: "What's the weather in San Francisco?"}]
)

message = runner.next_message
puts message.content

runner.feed_messages({role: "user", content: "Also check Boston."})
runner.params.update(max_tokens: 2048)
runner.run_until_finished
```